A game studio on Claude Enterprise is building an archive browser that groups Claude work by project. Its parser meets several session records for what the team thinks of as one project, and some thread content seems to appear in two exports.

This matches how the Compliance API represents the new projects experience. A project's conversation and each of its threads run as one or more remote sessions, listed by `GET /v1/compliance/apps/sessions/remote`. On each one:

* `product_surface` is `claude_projects`.
* `claude_project_id` is the project's ID, with the prefix `chan_`.
* `user` identifies the project's owner.
* `agent_id` is `null`.

The browser can group on `claude_project_id` and label `user` as the project owner. A thread that runs on a user's machine can also be returned as a local session, from `/v1/compliance/apps/sessions/local`. No field links the two records, so the browser has no identifier to join them on.